**An existing session doesn't justify linking a Claude identity**

A callback from Sign in with Claude, a beta service, may reach your back end from a browser that already has a session with one of your accounts. Attaching the Claude identity to that account looks like the obvious move, but the session alone is not a sufficient reason to do it. Attaching here means saving the ID token's `sub` claim, the identifier later used to look the account up, so leave it unsaved when being logged in is the only basis.